Passing responsibility to someone else comes up in two situations that the Rootly plugin for Claude addresses with a single slash command. One is the handoff of a Rootly shift, and the other is the handoff of the incident commander role. Either handoff can be prepared with /handoff, a command included in the plugin as listed in the Claude marketplace.